Turning on prompt caching did not exhaust the savings available to Anthropic's issue-triage agent. On an earlier Claude model, the agent handled 20 real bug reports with screenshots drawn from a public repository, and also a longer version of that job with 2.6 times as many tokens. Both cached runs became cheaper again once vision inputs were right-sized and tool definitions loaded only when needed. Those two changes are image resizing and tool search, which Claude Platform groups under input trimming.